**Duplicates and gaps in paginated MCP lists**

An item that shows up twice, or one that is missing, can result when a Model Context Protocol (MCP) server's data changes while a client is fetching a list page by page. Pages are cached independently and are not guaranteed to agree with one another. The recommended step for a client that needs one consistent view of the whole list is to start over from the first page, sending no cursor. This SHOULD-level rule comes from SEP-2549 (created 2026-04-09, status Final), preserved as a historical record of the design.